Enabling a personal Claude Code skill for a claude.ai account is done by uploading the skill to claude.ai. People do this, for example, to use the skill in Cowork, in cloud sessions and in scheduled tasks. Because the step is an upload, the claude.ai upload rules apply to it: the `SKILL.md` frontmatter may hold only the six Agent Skills spec fields, which are `name`, `description`, `license`, `compatibility`, `metadata` and `allowed-tools`. Any other field makes the upload fail.